An account executive believes she deserves credit for a new deal because she tried to add the buyer to a sequence weeks before it opened. That first attempt failed, and a later one went through.

Common Room's partner-built plugin for Claude settles this in path A of its roi-attribution skill, the route that starts from rep action rows and matches them to accounts by domain. Only rows with `status: "succeeded"` can source an opportunity. Rows marked `started` or `failed` cannot. The same contact can appear in several rows, as this buyer does, so Claude keeps every action for the domain with its `startedAt`, rep, action and `status`. The first touch that it reports is the earliest action that qualifies. For the sourced label on her deal, that rules out the failed attempt and leaves the successful send to be checked against the timing rule.